At a garden-planning app, the developer assumes that spending less on the bug-fixing agent means closing fewer tickets, so every ticket goes to Claude Opus 5.5 once, at `high`. Effort, the per-request setting that trades cost for intelligence, can be applied in two stages instead. Send each task at `low` first, check the result, and resend only the failures at `high`.

On Anthropic's SWE-bench Pro subset, that policy came out ahead on both measures. It solved 96.4% to 97.5% across run pairings for about $0.17 USD, whereas running everything once at `high` solved 94.8% to 95.8% for $0.29 USD. The figures were worked out task by task from the Claude Opus 5.5 runs of September 19 to 20, 2026. The benchmark is public and models might have seen its tasks, so the developer should confirm the result on the app's own tickets.